**Q: Am I right that all these extra examples and detailed instructions come at a cost, even when they help?**

You are. Anthropic's guide "Best practices for prompt engineering for 2026" names this as one of the challenges of advanced prompt engineering: it adds context overhead through additional token usage. Examples, multiple prompts and detailed instructions all consume tokens, and the guide calls context management "a skill in its own right."

Its advice is to use prompting techniques when they make sense and justify their usage, rather than by default. For fuller guidance on managing context effectively, the guide points readers to Anthropic's blog post on context engineering.